To save money, Priya told her inventory agent to condense its history at a very small size. Now the agent summarizes, then summarizes again almost immediately, and the stock counts barely advance.

She is using SDK-based context compaction, where `tool_runner` in the Anthropic Python SDK (0.74.1 or later) replaces the history with a summary once usage passes `context_token_threshold`. The Claude Cookbook of November 24, 2025 warns against setting that threshold too low, because the summary itself could trigger another compaction.

```python
compaction_control={
    "enabled": True,
    "context_token_threshold": 5000,
}
```

The 5,000-token value above was chosen for demonstration and is no universal recommendation. Priya should raise her number and experiment with different settings until one suits her workflow; the default is 100k. Had she been running Opus 4.6, server-side compaction would be the recommended choice.